**A Conversation About Streaming Tool Input on Microsoft Foundry**

Priya had built a code-generation assistant on the Claude API, and Tomas was bringing a second copy up on Microsoft Foundry. They talked it over at her desk.

"Your file-writing tool shows its contents as Claude produces them," Tomas said. "What does that?"

"Fine-grained tool streaming. I set `eager_input_streaming` to `true` on that tool and stream the request. The API then skips buffering and JSON validation for the tool's input."

"Do I lose it on Foundry?"

"No. Microsoft Foundry and the Claude API both offer it through the Messages API, on all models."

"So those two are the special cases?"

"They aren't. Support is identical wherever it's listed. Amazon Bedrock, Amazon Bedrock (bedrock-runtime), Claude Platform on AWS, and both Claude Models on Google Cloud offerings, Anthropic managed and Google managed, show the same thing: Messages API, Available, all models."

Tomas asked whether he should keep a list of models that accept the field. Priya said there was nothing to list, because the feature isn't tied to particular Claude models and every one supports it.

"Then the model never matters?"

"It matters for one data handling point. The feature is eligible for zero data retention, or ZDR, so a workload that requires ZDR can use it. Restrictions apply, though, when the request uses a model in the group called Covered Models."

"Anything I need to handle in code?"

"Guard your parse. Unvalidated fragments can add up to invalid JSON, and a `max_tokens` stop reason can cut a parameter off midway. If you can't parse the input, don't run the tool. Return a `tool_result` with `is_error` set to `true`."